Consult rate is the share of tasks on which an executor, the model doing the work, asks its configured advisor model for help. In Anthropic's Chartography chart-reading runs on Claude Managed Agents, the advisor was Claude Fable 5.1 and the rate depended heavily on the executor. A low-effort Claude Opus 5 executor consulted it on 88% of tasks in each of two runs. Claude Opus 5.5 at `low` effort consulted it on 1 of 300 tasks across three runs.